The `parsed_output` attribute sits on the response that `client.messages.parse()` returns in the Anthropic Python SDK. When the call includes an `output_format`, it uses structured outputs, which make Claude's response follow a JSON schema, and `parsed_output` is where the parsed result is read. The last line of this example prints it.

```python
from pydantic import BaseModel

client = Anthropic()


class Metadata(BaseModel):
    request_id: str


response = client.messages.parse(
    model="claude-opus-5-6",
    max_tokens=1024,
    output_format=Metadata,
    messages=[
        {"role": "user", "content": "Write metadata for request req_2abc3def."}
    ],
)

print(response.parsed_output)
```